# Pointing the Claude Desktop Microsoft 365 connector at a GCC High tenant

A GCC High tenant is selected for the built-in Microsoft 365 connector in Claude Desktop with `azureCloud: "us-gov-high"` on its `managedMcpServers` entry. The older field for this was retired in two stages. From v1.40609.0 (2026-08-27), tools validating against the published bootstrap JSON schema failed configurations containing it, although the app still translated it to `azureCloud`. That translation lasted until October 7, 2026; beyond the cut-off the entry is rejected, which leaves the connector unavailable until an administrator rewrites it. The retired field is `authorityHost`.